**I launch Claude Code with --setting-sources and now /output-style refuses to switch. I tried /config outputStyle=<style> as a workaround and that failed too. Why?**

Both commands write to the same place. `/output-style <style>` and `/config outputStyle=<style>` save the choice to `.claude/settings.local.json`. If your `--setting-sources` value omits `local`, the session never reads that file back, so Claude Code declines to write a setting that would do nothing. An Agent SDK session whose `settingSources` omits `"local"` behaves the same way. You'll see:

```text
Output styles are saved to local settings (.claude/settings.local.json), which this session doesn't load, so the style can't be changed here.
```

Adding `local` to the setting sources lets the switch go through.